**Q: Minimal TypeScript to start a Managed Agents session with a message and read what comes back?**

Given a `session` you have already created, the Claude Managed Agents pattern takes three steps: open the stream, send the message, iterate.

```ts
const stream = await client.beta.sessions.events.stream(session.id)
await client.beta.sessions.events.send(session.id, {
  events: [{ type: 'user.message', content: [{ type: 'text', text: 'Hello' }] }],
})
for await (const event of stream) { /* ... */ }
```

Both calls live under the SDK's `client.beta.sessions.events` namespace. The message is a `user.message` event whose `content` array holds a text block. Keep `stream()` above `send()`: with the reverse order, the agent may emit its first events before you are attached, and you will miss them.